A paralegal preparing for her team's onboarding has two doubts. She doesn't write code and fears a configuration format she can't edit, and she doesn't see why signed contracts are needed when the lawyers can state their positions. The cold-start-interview skill of the `commercial-legal` plugin (Anthropic's claude-for-legal repository) lists both matters among the failure modes Claude should avoid.

"Don't write YAML." The practice profile, the file recording the team's playbook, is prose with occasional tables, because users edit it in a text editor, not a schema validator.

"Don't skip the seed docs." Seed documents include recent signed agreements, and the skill requests 5-10 of them. The interview shows what the team thinks its playbook is, while the documents show what it actually is. The skill says both matter.